A workflow that needs CI validation for a Claude plugin marketplace repository should reference the action by its path followed by `@` and a full commit SHA, as in this example:

```yaml
- uses: anthropics/claude-plugins-community/.github/actions/validate-plugins@2b3c4d5e6f7a8b9c0d1e2f3a4b5c6d7e8f9a0b1c
```

Ending the same path in `@main` or `@v1` is labeled "Wrong — do not ship this". That verdict appears in the `RELEASING.md` file of validate-plugins, the action kept under `.github/actions/validate-plugins` in `anthropics/claude-plugins-community`.